External knowledge restriction is the technique to choose when Claude's answer should come strictly from supplied material. It consists of an explicit instruction in the prompt: use only the information in the provided documents, and do not draw on general knowledge. It is grouped with the advanced methods for reducing hallucinations, which are outputs that are factually incorrect or inconsistent with the given context. The restriction does not guarantee accuracy, so critical information still has to be validated.